# The Server Factory in v2 of the MCP TypeScript SDK

A server built on v2 of the MCP TypeScript SDK (`@modelcontextprotocol/server`) is organized around a factory, a function that produces a server object on demand. The Node/TypeScript v2 guide in the mcp-builder skill of the anthropics/skills repository names this function `createServer()`. It builds a fresh `McpServer` and registers each tool, resource and prompt on that new object. Nothing is registered on a shared instance outside the function.

The developer writes the factory but never invokes it. The transport entry points invoke it, and they do so at different rates. `serveStdio(createServer)` runs the factory a single time for the stdio connection. `createMcpHandler(createServer)` runs it once per HTTP request, which means the HTTP server holds no state from one request to the next and scales horizontally without changes. Both transports can be served from one file; the guide's complete example selects between them with the `TRANSPORT` environment variable.

Per-request construction also allows per-caller construction. Behind `createMcpHandler`, the factory is handed the request context, so `createMcpHandler(({ authInfo }) => ...)` builds an instance for one authenticated caller.

The rule that follows is that each call must return a new `McpServer`. Breaking it is hard to notice. A factory that hands back one shared instance gets through manual tests and the self-check script, since both send one request at a time. The fault shows when a request arrives while another is still being served: that request fails with `-32603` "Internal server error", and the cause is reported only to the handler's `onerror` option.